# Troubleshooting the Sentry Triage Quickstart: Symptoms and Causes

These entries cover the scheduled Claude Managed Agent in `managed-agents/sentry` of Anthropic's claude-quickstarts repository.

**The session fails with `mcp_egress_blocked_error`.** The environment uses `networking.type: limited` and lacks `allow_mcp_servers: true`. That setting is the opt-in for the platform's own connection to declared MCP servers. It is separate from `allowed_hosts`, which gates only what shell commands can reach and stays at `[]` in this quickstart.

**Sentry rejects every call.** According to the quickstart, Sentry's hosted MCP server treats a `Bearer` token as one from its own OAuth flow, tied to the approving user and that user's standing in the org. SSO-enforced or otherwise policy-restricted organizations can refuse it, which was seen as 403s on Sentry's own org. Treat any SSO org as possibly affected until a manual run proves otherwise. An org auth token or internal integration token does not help inside the vault: it works only as `Authorization: Sentry-Bearer <token>`, a fixed scheme of `mcp.sentry.dev` that no org can alter and the vault cannot send. See "Known limitations" in the README for the `sentry-cli` alternative.

**`setup.sh` never opens the OAuth flow again.** It skips OAuth when a listed credential matches the MCP URL. Archived credentials are unlisted, so archive the old one, re-run and approve in the browser. The vault ID is in `claude-lock.json` under `./vaults/sentry-triage.yaml`.

```bash
ant beta:vaults:credentials list --vault-id <vault-id>
ant beta:vaults:credentials archive --vault-id <vault-id> --credential-id <credential-id>
./agents/setup.sh
```

**Scheduled runs use an old prompt.** The deployment kept the agent version pinned at creation, while hand-started sessions take the latest. Calling `deployments.update` with the bare agent ID, which means "latest version", re-pins it.